`traceparent` is the header that the `anthropic` SDK attaches to each request so the Claude API can find the SDK's OpenTelemetry span. Its format is `00-<trace id>-<span id>-<flags>`. The trace ID and span ID belong to the SDK's span, and the API parents its SERVER span there. In the flags, bit 0 is the sampled flag and bit 1 marks the trace ID as random, so `03` means both are set. Tracing is in beta, and the server-side spans are available on the Claude API only.

```
00-1d5dcf464f37ba0cf3357bef68d5319e-a33e2f3d458804bc-03
```